**I'm in-house employment counsel and our investigation logs get long. Am I right that investigation-query is for the times I want an answer from the record without going back through every single entry?**

Yes, that's the stated purpose. In the Employment Counsel Plugin (employment-legal) from Anthropic's claude-for-legal repository, the `investigation-query` skill's description says to use it "when the attorney needs to query the investigation record without re-reading every entry." You put a question to the open investigation log, such as what a witness said or where accounts diverge, and Claude answers from the log. What comes back is a draft for your review, since the plugin leaves verification and decisions to the lawyer.